For organizations that want device management to be unified and real-time across their whole estate of devices, Microsoft Intune co-management is one of the capabilities offered by an endpoint security and management product in the Claude Marketplace. The product whose listing states support for this Intune arrangement is Tanium Cloud.